Code Mode, an experimental Claude Code feature in which Claude writes JavaScript that makes several tool calls in one step, can't start while some settings are on. One example is an API key helper on a direct connection to Anthropic. This restriction applies in addition to the feature's other requirements, such as Claude Code v2.1.323 or later, a supported model, and an interactive `claude` session in a terminal.